**Where to stand when running MCP tunnel setup commands**

An engineer who opens a new shell partway through a Docker Compose install of a Claude Enterprise MCP tunnel should first change to the folder that has `docker-compose.yaml` and `.env` in it. Beside those two files are `data` and `config`, the latter for `tunnel-client.yaml` and `mcp-proxy.yaml`. In the reference steps, that deployment directory is called `mcp-tunnel`. Pick another install name if an existing tunnel stack on the same host runs from a directory of that name, because a repeat swaps out its containers and may write over its files.